**Q: Did anything change about data retention when Claude Code's default Opus changed? And how do I keep Opus 5.5?**

It did. Claude Code 2.1.354, dated December 21, 2026, changed the default Opus to a model that requires data retention. The exception was an organization confirmed for zero data retention with that model. The confirmation has to cover the new default model itself.

The way to stay on Claude Opus 5.5 is the environment variable `ANTHROPIC_DEFAULT_OPUS_MODEL`. Set it to Opus 5.5 before starting Claude Code, for example with the model ID `claude-opus-5-5`:

```bash
export ANTHROPIC_DEFAULT_OPUS_MODEL=claude-opus-5-5
```